The IAM role for the Claude Security GitHub Action on Amazon Bedrock receives a single policy and nothing else. It allows two actions, `bedrock:InvokeModel` and `bedrock:InvokeModelWithResponseStream`, on four resource patterns: two inference-profile patterns (`us.` and `global.`) and two foundation-model patterns, all matching Claude models.

```json
{
  "Version": "2012-10-17",
  "Statement": [
    {
      "Effect": "Allow",
      "Action": ["bedrock:InvokeModel", "bedrock:InvokeModelWithResponseStream"],
      "Resource": [
        "arn:aws:bedrock:*:*:inference-profile/us.anthropic.claude-*",
        "arn:aws:bedrock:*:*:inference-profile/global.anthropic.claude-*",
        "arn:aws:bedrock:*::foundation-model/anthropic.claude-*",
        "arn:aws:bedrock:::foundation-model/anthropic.claude-*"
      ]
    }
  ]
}
```